Claude Mythos 5.2 is the current model in Anthropic's Mythos line and succeeds Claude Mythos 5. For developers already using the older model (`claude-mythos-5` on the Claude API), Anthropic provides a migration guide. The guide describes what changes when an integration moves from Claude Mythos 5 to Claude Mythos 5.2.